**If `run_bash` strips the API keys, that means the command is isolated, correct?**

No. Removing credentials and isolating a process are different things, and Anthropic's Python orchestration mode example for the Claude API does only the first. Its local bash handler launches each command like this:

```python
without_keys = ["env", "-u", "ANTHROPIC_API_KEY", "-u", "ANTHROPIC_AUTH_TOKEN"]
proc = subprocess.run(
    [*without_keys, "bash", "--norc", "-c", command],
    cwd=WORK_DIR,
    capture_output=True,
    text=True,
    errors="replace",
    timeout=BASH_TIMEOUT_SECONDS,
)
```

The two `-u` flags unset both credential variables, and `--norc` stops bash from reading `~/.bashrc`, a file that could export them again. Together they keep the keys out of the command's environment. They do not sandbox it: the command still executes with all the permissions of the process that started the example.